A platform engineer at a software company is asked by the legal team to set up a weekly check of upcoming product launches, and she wants to know how much is already built. The Launch Radar managed-agent template, in Anthropic's claude-for-legal GitHub repository, scans a Jira, Linear or Asana tracker for launches likely to need legal review. It supplies four pieces. The first is a working manifest, deployed with:

```bash
../../scripts/deploy-managed-agent.sh launch-radar
```

The second is a security-tiered pipeline, in which `tracker-reader` alone touches untrusted ticket text and `memo-writer` alone holds Write. The third is a memo, `./out/launch-radar-<date>.md`, that cites every launch back to its tracker URL. The fourth is a handoff path: when a launch needs a full legal review memo, the orchestrator emits a `handoff_request` for the `launch-review` skill. The template is a cookbook and still needs adapting before use.